**`link_id` on `ccr_agent_proxy_provisioning_link_generated`**

`link_id` is the identifier of an agent proxy provisioning link, the one-time link an organization owner generates so that a teammate can submit a credential into a Claude Code agent proxy profile. The Compliance API includes it on the `ccr_agent_proxy_provisioning_link_generated` activity from `GET /v1/compliance/activities`. Its purpose is correlation only. It is not a bearer credential, because redeeming the link requires an org-member session.